Droids are the AI-powered software engineering systems built by Factory, a company that uses Claude to run them. Their range extends from code review and documentation to end-to-end coding tasks, including refactors, migrations and feature requests. Anthropic's case study on Factory says the Droids use AI to analyze codebases, make decisions and execute tasks with minimal human intervention.